**Text after the results failed, so I moved it in front. Different error?**

*Mixed turn on the Claude API, web fetch plus my command tool. I put my note before the `tool_result` block and now see this:*

```text
`tool_use` ids were found without `tool_result` blocks immediately after: toolu_01PjgRJLbXrXEMZwDNYLnBqk. Each `tool_use` block must have a corresponding `tool_result` block in the next message.
```

You hit an earlier check. That is the client tool error, about tools that your code runs, and it fires sooner than the error about an unresolved server tool call. Three follow-up mistakes produce it: content placed ahead of the results (your case), results for only some of the `tool_use` IDs, and a message with no `tool_result` blocks at all. Remove the note entirely and answer every client `tool_use` ID.